Priya administers developer tooling for a logistics company whose organization is managed in Anthropic's Enterprise Admin Console. Months ago she saved some hooks in the console. Engineers still copied those hooks onto their laptops by hand, along with a team status line pasted from a wiki.

Claude Code 2.1.336, released December 3, 2026, addressed this. It added hooks and a status line to the settings that Claude Code applies from an organization managed in the Enterprise Admin Console. The change included hooks that were already saved in the console, so Priya's existing entries were covered along with new ones.

Priya should review what is stored in the console before engineers update, because those saved hooks are part of what this version applies. Each engineer can confirm the installed version with:

```
claude --version
```